**Q: In the Zoom plugin's RTMS bot example, does the very first WebSocket connection back off exponentially when it fails? I figured all the retries did.**

The initial connection does not back off exponentially; it uses a constant delay. The RTMS (Real-Time Media Streams) bot guide in the partner-built Zoom plugin, in Anthropic's anthropics/knowledge-work-plugins repository, sets three customizable defaults for it: a 10-second handshake timeout, at most 5 attempts, and a fixed 5-second wait between retries.

```javascript
connection_timeout_ms: 10000,        // Handshake timeout (default: 10s)
connection_max_attempts: 5,          // Max connection attempts (default: 5)
connection_retry_delay_ms: 5000,     // Constant retry: 5s (default: 5s)
```

Exponential backoff is what the guide uses for mid-stream reconnection after network failures, which has its own separate settings.